A chief of staff has two questions about a supplier contract. Does the board legally have to approve it? And what should be done about a director who owns part of the supplier?

The `/written-consent` skill in the corporate-legal plugin of Anthropic's claude-for-legal repository answers neither, and it lists both among the things it does not do. It does not determine whether an action legally requires board approval, because "that judgment belongs to the attorney." It also does not advise on director fiduciary duties or on resolving conflicts of interest. In the skill's words, "it flags conflicts, the attorney handles them."

What he can get from the skill is a drafted unanimous written consent and a signatory checklist noting that a named director has a disclosed interest, with a prompt to confirm whether recusal or disclosure is appropriate. Both of his questions go to the attorney.